Deciding that a block of Claude's reasoning has no text on the basis of one blank stream event is a mistake, because the same block may carry text in other events. Uneven pacing is likewise normal on the Claude API: content is processed in batches, which lets a big piece of thinking text arrive among small ones. A streaming client that appends each piece as it comes, blank or large, handles both cases. The event type concerned is `thinking_delta`.